To save effort, the maker of a car-repair diagnostic tool plans to copy Claude's best reasoning about a common engine fault into other mechanics' chats, whatever model or account those chats use.

That plan runs into preserved thinking, which governs the reuse of thinking blocks (the reasoning Claude returns with a turn). On models that have it, such as Claude Fable 5.2 and Claude Opus 5.5, a block has up to three ties. The first is everything that preceded it: `system`, `tools` and every earlier message. The second is the model, since each model reads only some other models' blocks. The third applies to some models only, whose blocks are tied to an account.

A block pasted after different messages fails the prefix check, and the request can get a 400 error. The tool should return each block in the conversation that produced it, with that history unchanged.